**Pointing a Claude Code marketplace entry at a non-default npm registry**

Suppose a plugin called `formatter` is published as a scoped npm package on `https://npm.example.com`, and users should receive a release that matches `^2.0.0`. The maintainer of the Claude Code plugin marketplace writes the package name, the range, and the registry URL into the plugin's entry in `marketplace.json`:

```json
{ "name": "formatter", "source": { "source": "npm", "package": "@<SCOPE>/<NAME>", "version": "^2.0.0", "registry": "https://npm.example.com" } }
```

The inner `"source": "npm"` marks the object as an `npm` plugin source.